**Disclosure: tier 1 of progressive disclosure**

Disclosure is the step in Agent Skills support that follows discovering skills and parsing their `SKILL.md` files. The client tells the model what skills exist without loading their full content. It corresponds to tier 1 of progressive disclosure, the three-tier loading strategy of skills-compatible agents. Tier 1 is the catalog of names and descriptions loaded at session start, while full instructions (tier 2) and resources (tier 3) load later.